Among the tools of the Google Compute Engine MCP server, a Claude marketplace plugin, three are named for inspecting instances. `get_instance_basic_info` refers to an instance's basic information, `list_instances` to the instances themselves, and `list_instance_attached_disks` to the disks attached to an instance. The marketplace listing shows the tool names and does not document their inputs.